The owner of a plant-care app approved a spending ceiling for tuning its Claude-powered diagnosis feature: six rounds, two reps, 150 cases. During setup, the developer decides that three reps are needed and sees the total climb past the limit. Quietly dropping 50 cases from later rounds would make the numbers fit.

That is the move to avoid. By default, an eval hill-climbing loop, which changes the app and reruns the eval each round, uses the same set of cases every time and never silently subsets it to meet a budget. The round count, reps and case count shown in the cost estimate must be what actually runs. When reps or the data split later push the total above the approved ceiling, raise it before proceeding. The developer therefore tells the owner about the overage first and waits to run the rounds.